Reviewing Safety Cases becomes the job of an organization's own staff once it connects its own bucket for the Enterprise Frontier Safeguards beta on Claude Platform. Anthropic Human Review has to be off in that configuration, so the work falls to the customer's reviewers. The setup step that brings this requirement is called customer-owned storage.